**Q: The MCP Inspector's Network tab shows dots where my auth header should be, so the token has been stripped from the log, right?**

No, it is still there. In the MCP Inspector (v2), credentials in the Network tab are masked, not removed. The log keeps values exactly as they were sent, and credential headers and bodies are displayed as `••••••••` behind a **Reveal** toggle.

That is useful for debugging, because switching on **Reveal** shows what really went over the wire, such as the token in a rejected request. It also means the dots only hide the value from view, so anyone using that tab can reveal it.